Printing Claude's answer in PHP on Amazon Bedrock's `bedrock-mantle` endpoint means searching `$message->content` for the first block whose `type` is `text` and reading its `text` property. The request behind that answer uses named arguments in camel case, so the token limit is `maxTokens`, alongside `model` and `messages`. The client that sends it is `MantleClient` from the `Anthropic\Bedrock` namespace.

```php
use Anthropic\Bedrock\MantleClient;

$client = new MantleClient(awsRegion: 'us-east-1');

$message = $client->messages->create(
    model: 'anthropic.claude-opus-4-8',
    maxTokens: 1024,
    messages: [
        ['role' => 'user', 'content' => 'Explain recursion briefly.'],
    ],
);

echo array_find($message->content, fn ($block) => $block->type === 'text')->text;
```